# How to receive raw audio in a Linux Zoom bot

The Zoom plugin for Claude, kept under `partner-built/zoom-plugin` in the anthropics/knowledge-work-plugins repository, has a guide to the Zoom Meeting SDK for Linux, a C++ native SDK for headless meeting bots. These steps follow its audio example.

**1. Write a delegate.** A delegate is a class whose methods the SDK calls when data arrives. Include `rawdata/rawdata_audio_helper_interface.h` and subclass `IZoomSDKAudioRawDataDelegate`:

```cpp
#include "rawdata/rawdata_audio_helper_interface.h"

class ZoomSDKAudioRawData : public IZoomSDKAudioRawDataDelegate {
public:
    void onMixedAudioRawDataReceived(AudioRawData* data) override {
        pcmFile.write((char*)data->GetBuffer(), data->GetBufferLen());
    }
    void onOneWayAudioRawDataReceived(AudioRawData* data, uint32_t node_id) override {
    }
};
```

The first callback carries PCM audio mixed from all participants. The second carries audio from one specific participant. `GetBuffer()` and `GetBufferLen()` give the bytes and their length.

**2. Subscribe once the meeting is joined.**

```cpp
IZoomSDKAudioRawDataHelper* audioHelper = GetAudioRawdataHelper();
audioHelper->subscribe(new ZoomSDKAudioRawData());
```

**3. Run a GLib main loop.** The example's `main()` calls its own `InitMeetingSDK()` and `AuthMeetingSDK()` functions, then enters a loop with a timeout callback that returns `TRUE` to keep running:

```cpp
#include <glib.h>

GMainLoop* loop;

gboolean timeout_callback(gpointer data) {
    return TRUE;  // Keep running
}

int main(int argc, char* argv[]) {
    InitMeetingSDK();
    AuthMeetingSDK();
    loop = g_main_loop_new(NULL, FALSE);
    g_timeout_add(1000, timeout_callback, loop);
    g_main_loop_run(loop);
    return 0;
}
```

**4. Complete every event listener.** Interfaces such as `IMeetingServiceEvent` and `IMeetingParticipantsCtrlEvent` declare many pure virtual methods. Each one needs an implementation, even an empty body, or the compiler reports "invalid new-expression of abstract class type". The guide says to check the SDK headers for the complete list, and notes that specific methods and types may vary by SDK version.